**Channel rules match names, not IDs**

A Claude Tag channel rule, which attaches a bundle to Slack channels by pattern, looks at a channel's name and ignores its channel ID. Renaming a channel therefore changes its access. The channel gains the bundles from rules that match the new name, and it loses whatever came from rules that matched only the old name. Like other access changes in Claude Tag, this takes full effect in new threads.